Two colleagues, one on a Mac and one on Windows, both see "Two Claude Code config files exist." Each needs to learn which of the two files, `.config.json` or `.claude.json`, holds their real setup before moving one aside.

On platforms other than Windows, Claude Code's message includes a `grep` command to run in the shell, with the paths filled in:

```bash
grep -c -E '"(hasCompletedOnboarding|mcpServers)"' "/home/you/.claude/.config.json" "/home/you/.claude.json"
```

The file with the higher count is usually the one holding the setup, and the command prints nothing else from the files. The Mac user runs the version in her own message.

On Windows, the message has no `grep` command. It says `The one with hasCompletedOnboarding or mcpServers in it is usually yours.` The Windows user opens both files and sees which one contains `hasCompletedOnboarding` or `mcpServers`.